**Inline SSM policy for `/claude-code/` parameters**

The inline SSM policy shown here is how LEARNINGS.md in `anthropics/riv2025-long-horizon-coding-agent-demo` resolves the demo's missing SSM write permissions. It allows four parameter actions and limits them to parameters under `claude-code/`. `<REGION>` is the target AWS region and `<ACCOUNT_ID>` the 12-digit account number.

```json
{
  "Version": "2012-10-17",
  "Statement": [{
    "Effect": "Allow",
    "Action": [
      "ssm:PutParameter",
      "ssm:GetParameter",
      "ssm:GetParameters",
      "ssm:DeleteParameter"
    ],
    "Resource": "arn:aws:ssm:<REGION>:<ACCOUNT_ID>:parameter/claude-code/*"
  }]
}
```